# Two ways to write the same text message for Claude

A plain text message can be written for the Claude Messages API in a long form or a short form, and both mean the same thing. The long form is an array of typed blocks, here with one `"text"` block: `{"role": "user", "content": [{"type": "text", "text": "Hello, Claude"}]}`. The short form replaces that array with a bare string: `{"role": "user", "content": "Hello, Claude"}`. Either form is a valid value for the `content` field of an entry in `messages`.